If `/formatting_standards.md` already exists in a Claude Managed Agents memory store (public beta, a persistent collection of text files), this Python SDK call does not overwrite it:

```python
client.beta.memory_stores.memories.create(
    store.id,
    path="/formatting_standards.md",
    content="All reports use GAAP formatting. Dates are ISO-8601...",
)
```

The request fails with a `409` because the path is taken. The response points to the memory occupying that path through `conflicting_memory_id`, and the error's name is `memory_path_conflict_error`.